# Four assumptions to drop before using the Safety Cases API on AWS or Google Cloud

The Safety Cases API, part of the Compliance API, lets an organization's tools find the Safety Cases that Anthropic sends, read their flagged messages, and respond. Teams on Claude Platform on AWS or Claude Models on Google Cloud (Anthropic managed) may arrive with expectations that don't hold.

**"It's a Claude API feature, so our platform is left out."** Both cloud platforms offer it, alongside the Claude API. It is in beta on all three, for the Messages API on all models.

**"We can look up any message we've sent."** Each read is checked against three limits. One of the organization's Safety Cases must list the message, the message must not have been sent with a user profile, and the organization may send 40 message reads per minute. Going past that rate returns a 429 error. The allowance belongs to the organization, so two workers that each send 25 reads in a minute exceed it together.

**"A header will unlock user-profile messages."** On these two platforms the `anthropic-user-profile-id` header unlocks nothing, and including it makes a message read fail. The content of a message sent with a user profile has to come from its Transcript file, which is in the workspace's Case bucket if the workspace has one.

**"We can send a first impression now and refine it later."** The organization has 7 calendar days, counted from the Safety Case's `created_at`, to send one request that tells Anthropic what the investigation found. That request closes the Safety Case, and the response stays as sent. Plan the reads and any Transcript file lookups so that they finish inside the 7 days and ahead of the response.